`thinking.display: "updates"` does not guarantee a note before every tool call. The setting, in beta on the Claude Messages API under `thinking-display-updates-2026-08-18`, shows progress updates, the short notes that Claude writes between tool calls. Supported models, Claude Fable 5.2 and Claude Opus 5.6 among them, can skip an update, or they can write a short remark as a text block. An app needs handling for both cases, so it should render text blocks as well and tolerate a tool call that arrives with no note.